A product operations manager keeps a calendar reminder that says "redo competitor grid," and he snoozes it for weeks. Meanwhile the rivals keep releasing, and the comparison goes out of date.

A scheduled task in Claude Cowork makes the teardown recur. He can ask Claude to set one up, or open Scheduled in the sidebar. His customized `/competitive-brief` skill, which began in the Product Management plugin, then re-browses the competitor set and rewrites the matrix on a weekly check:

```
Set up a scheduled task for every Monday at 9am: if a new quarter folder exists under Product/competitive, run /competitive-brief, write the matrix and gap brief there, and post a one-line summary of new exposed cells.
```

The check is weekly, but the condition ties the refresh to a new quarter folder. "Exposed cells" are the matrix entries where his product is exposed.